Kenji, an IT administrator at a publishing house, copies a friend's Terraform snippet that lists the developers in an Anthropic organization. His friend uses a Console organization, while Kenji's company has a Claude Enterprise organization, and he wonders whether the same role names apply.

Mostly they do not. In the Anthropic Terraform provider (public beta), the `roles` filter of the `anthropic_organization_users` data source, which looks up an organization's users, accepts different values depending on the organization type:

- Console and API organizations accept `user`, `developer`, `billing`, `admin` and `claude_code_user`.
- Claude Enterprise organizations accept `user`, `owner`, `primary_owner`, `membership_admin` and `managed`.

Only `user` is on both lists, so the friend's `developer` value is not among those accepted for Kenji's organization. He picks from the Claude Enterprise values:

```hcl
data "anthropic_organization_users" "owners" {
  roles = ["owner", "primary_owner"]
}
```